A localization team has a helper that lets Claude translate product text through a translation service. Every developer holds a personal key for that service. Tomás keeps pasting his key into the shared settings file and deleting it again before each commit.

Claude Code makes that routine unnecessary. The helper is an MCP server added at project scope, the scope that saves the server in the repository's `.mcp.json` file for everyone who clones it. The server reads its API key from the environment variable `TRANSLATE_KEY`. Tomás opens `.mcp.json`, finds the empty `env` field in the server's entry, and writes a reference to the variable:

```json
"env": { "TRANSLATE_KEY": "${TRANSLATE_KEY}" }
```

Now the committed file holds only the variable's name. Each developer sets `TRANSLATE_KEY` in the shell before starting Claude Code, which substitutes the real key when the session starts.